Code the agent generates lives on the `agent-runtime` branch, alternative per-issue branches take the form `issue-N`, and the active branch for the harness (the code that runs the agent) was listed as `kb/improved-harness`. PascalCase applies to Python classes and to TypeScript/React components. Function names differ by language: camelCase in TypeScript/React, and snake_case in Python, where variables are snake_case too. These are the conventions in the ONBOARDING.md guide of Anthropic's archived Long-Horizon Coding Agent Demo.